# Allowed and denied decisions in openshell-policy, compared

The openshell-policy reference in anthropics/claude-quickstarts stores the decisions of OpenShell sandbox supervisors in two places with different purposes. Allowed decisions are evidence for `promote`, which keeps rules that Claude Managed Agents sessions used, and `shrink`, which removes unused ones. Denied decisions are kept for people to read. A profile is one kind of agent.

| | Allowed | Denied |
|---|---|---|
| Location | `state/ocsf/<profile>/<session>-gateway.jsonl` | `state/denied/<profile>/<session>.jsonl` |
| Tagged with | Session and profile, in OCSF's `unmapped` object | Session, profile and agent |
| Handling | Parsed strictly by `shorthand.py` | Unparsed, one JSON string each |
| Readable by `promote` and `shrink` | Yes | No |

On the allowed side, `agentpolicy collect-audit` watches the gateway's `WatchSandbox` stream for sandboxes labelled `app=openshell-policy` and saves resume cursors so that a restart loses no place. Because the agent picks parts of every line, a line is use only when it passes the strict parse, names a rule in the sandbox's current policy and, for a connection, comes from a binary the rule lists. Everything else is discarded.

Denials get their own files because the gateway holds its copy only in a memory buffer. That buffer disappears when the gateway restarts or the sandbox is deleted, and an agent can push denials out of it by generating other traffic. The stored text should be read as partly written by the agent. It contains no filesystem denials, since OpenShell does not log them.

The denial files also have size limits. A line longer than 2,000 characters is cut in the middle and marked `truncated`; the tail is preserved because the supervisor's reason comes last. A session's file ends at 5 MB with a final record marked `full`, because an agent can produce denials at no cost and the ledger sits on the same disk.